**Q: My plant manager wants a KPI for everything we roll out. What number does data-consolidate improve, and why does it matter so much if it only joins data?**

The data-consolidate skill in Claude for Manufacturing describes its metric as "Enabling only." It does not move a plant number by itself, and the measure it gives is whether downstream skills can run.

Its importance comes from what depends on it. The skill feeds `quote-build`, `daily-production-report` and every reporting skill, and those skills read its consolidated dataset in place of the raw sources. If the join is wrong, they are wrong too, in ways that are hard to debug.